A product manager wants to hand a small interactive tool to a colleague. His worry is the packaging: he does not want to send a folder of stylesheets and scripts, or explain which outside libraries it relies on.

The Playground plugin in the Claude marketplace avoids that problem through the form of its output. It generates playgrounds, which are interactive HTML explorers with visual controls, a live preview panel and a copyable prompt. Every playground is a single HTML file. All of its CSS and JavaScript is inline, meaning the styling and the code are written inside that same file, so it requires no external dependencies.

He can type `/playground` followed by what he wants to explore, and the one resulting HTML file is the whole tool that he passes along.